Months ago, Anthropic signed off in writing on the screening standards of a vendor that offers Claude-powered materials-science tools. Now a developer scripting the intake process wonders whether to start with those standards or with the list Anthropic provides.

For Enterprise Frontier Safeguards (EFS) on Claude Platform, criteria that Anthropic approved in writing come first. The script should:

1. Apply the approved criteria to the customer.
2. Record the criteria, the date, and the result.
3. If the customer meets them and has a direct agreement with the vendor, mark the customer as eligible, skipping Anthropic's eligibility list.
4. If the customer doesn't meet them, also check the eligibility list.

Passing the criteria alone isn't enough to skip the list: the direct agreement is also required. This order holds only for criteria with Anthropic's written approval.